Petra supports a few hundred engineers. She pushed out a centrally controlled Claude Code configuration and can't tell whether it contains a mistake. Meanwhile, tickets arrive that say only "Connection error", which leaves her guessing between a refused connection and a certificate problem.

Claude Code 2.1.33 (February 6, 2026) made both problems visible. From that release, errors from invalid managed settings, the configuration that an administrator controls, were surfaced. The release also improved error messages for API connection failures, which began to show the specific cause, such as ECONNREFUSED or SSL errors, instead of the generic "Connection error". Petra asks the affected engineers to run `claude --version`. Those below 2.1.33 update, reproduce the failure and send her the specific cause that the message names.